`/claude-api` is a Claude Code skill that was added in version 2.1.69, released on March 5, 2026. Its stated purpose was building applications with the Claude API and the Anthropic SDK. The skill's name takes the form of a slash command:

```
/claude-api
```

Running `claude --version` shows which Claude Code version is installed, so a developer can check it against 2.1.69.